**Q: Wrapping an API with hundreds of endpoints as an MCP server. One tool per endpoint?**

No. The `build-mcp-server` skill in anthropics/claude-plugins-official says that for a large API, with dozens to hundreds of endpoints, listing every operation as a tool floods the context window and degrades model performance. It recommends Pattern B, search + execute, which exposes two tools:

```
search_actions  — Given a natural-language intent, return matching actions
                  with their IDs, descriptions, and parameter schemas.
execute_action  — Run an action by ID with a params object.
```

The server keeps the full catalog of actions internally. In the flow the skill describes, Claude searches by intent, picks a matching action and executes it by ID with a params object, so the context stays lean.